Ahead of a review with a retired couple, an advisor notices that the firm's portfolio platform has paired their holdings with one particular model portfolio. He wonders whether the pairing means that the couple holds too much or too little in stocks.

Under the platform-analytics rules in Anthropic's Claude for Financial Advisors plugin, the pairing is not to be reported that way. The closest-model match is the platform's own finding: the model that the connected platform finds nearest to the portfolio's equity split. Claude is told to report it plainly as the platform's nearest match, and never as a judgment that the household's split is right or wrong. Across the plugin, Claude gathers and presents information, while the advisor exercises judgment, makes the recommendation and gives the advice.